Whether the bucket behind an External Storage passes Anthropic's check is reported by two Claude API beta webhook events. A failed check is `external_storage.failed`, and passing again is `external_storage.recovered`. To find the affected storage, read `external_storage_id`, which has the form `estrg_...`, in place of the deprecated `id`. The data includes `organization_id` but leaves out `workspace_id`. The corresponding types are `BetaWebhookExternalStorageFailedEventData` and `BetaWebhookExternalStorageRecoveredEventData`.

```text
type: "external_storage.recovered"
external_storage_id: string
organization_id: string
id: string
```